**Someone sent us a DMCA takedown. If I run it through the ip-legal plugin, will it confirm whether their claim is valid?**

Validating the sender's claim is one of the things the takedown skill explicitly does not do. In `--respond` mode, the mode for triaging a notice you received, the skill from Anthropic's claude-for-legal repository gives a structured read of the incoming notice and lays out four options: comply, counter, engage or ignore.

```
/ip-legal:takedown --respond
```

Every authority in that read is flagged for verification by a subject-matter expert (SME). Treat the result as an organized triage whose authorities still need checking, and not as confirmation that the claim holds or fails.